**I've seen MCP proposals about retries and more resilient connections. Didn't those already solve long-running requests, making tasks redundant?**

They help, but they weren't judged enough. SEP-1686, the Model Context Protocol tasks proposal created 2025-10-20, looked at three transport-layer proposals: #1335, #1442 and #1597. They address concerns such as connection resilience, request retry semantics and stream management for the sHTTP transport. The authors called these valuable improvements that can mitigate many scaling and reliability problems with requests that take a long time.

Their conclusion was still that transport work alone falls short for task use cases. Even with perfectly reliable delivery, data-layer needs remain, such as actively checking a request's status and retrieving its result later. The SEP is kept as a historical record of that reasoning.